A developer at a software reseller keeps a record for each of his end customers through the Claude API. After updating his dependencies, a field that described how each customer is connected has vanished from the types.

He is using user profiles in the Anthropic TypeScript SDK. Version 0.123.0 (2026-09-01) removed `relationship` from the beta user profiles in favor of `access_type`, so his code should switch to `access_type`. That release also added `external_user_onboarded_at`.

Two later releases extended the resource. Version 0.125.0 (2026-09-10) added the `user-profiles-2026-09-04` beta value and `external_user_details`. Version 0.126.0 (2026-09-15) added a `workspace_id` parameter to the user profiles methods. To have all of these he needs 0.126.0 or later. User Profiles were made generally available afterwards, in version 0.136.0 (2026-10-20).